Keeping a 1M context and 128K max output does not require paying the $60 that one million input tokens plus one million output tokens cost on Claude Fable 5. Those limits also come at $4 input / $20 output with knowledge through October 2026, which is Claude Opus 5.6. At $2 / $10 with the same October cutoff, the model is Claude Sonnet 5.6. Starting from $0.10 / $0.50 with a June 2026 cutoff, it is Claude Haiku 5.5. Fable 5's own knowledge cutoff, January 2026, is earlier than any of these.